A per-row query replacing a batch tops the list of known failure patterns that an agent looks for when reading a suspect deploy's diff in Anthropic's "Ship Your First Managed Agent" workshop. Next, roughly by frequency, come a cache decorator that was removed "temporarily", a new query lacking an index, a blocking call inside an async handler, and a retry loop without backoff. The ranking is only approximate. These five patterns come from the `incident-triage-runbook` skill, the SRE runbook for the workshop's fictional e-commerce stack in anthropics/cwc-workshops.